The listener-creator skill in Anthropic's Email Agent Demo gives Claude a file naming convention for listeners, the TypeScript files that react to email events. Names are written in kebab-case, meaning lowercase words joined by hyphens, and should match the listener's purpose. The skill's own examples are `boss-urgent-watcher.ts`, `auto-archive-newsletters.ts`, `package-tracking.ts` and `daily-summary.ts`.